On older Claude Code releases, a `.worktreeinclude` pattern beginning with `**/` had just one way to pull files from a directory that was gitignored as a whole into a new worktree: the directory itself had to match the pattern. Finding the first name after `**/` among the names in the directory's path, which now also triggers the copy, wasn't enough. That narrower behavior applied to versions before v2.1.239.